A developer-tools engineer is packaging a Claude Code plugin for her team. It depends on a small helper program she'd like to bundle, and her onboarding page needs a link that opens Claude Code with a prompt several lines long.

Claude Code 2.1.91 made both possible. Plugins can ship executables under `bin/`, and those executables can be invoked as bare commands, by name alone, from the Bash tool. She places the helper in the plugin's `bin/` directory.

For the link, the same release added multi-line prompts to `claude-cli://open?q=` deep links. Encoded newlines, written `%0A`, used to be rejected and are now accepted. Her prompt goes after `q=`, with `%0A` at the line break:

```
claude-cli://open?q=first%0Asecond
```